**`gen_ai.response.time_to_first_chunk`**

`gen_ai.response.time_to_first_chunk` is an attribute on the Anthropic Python SDK's OpenTelemetry span for a streamed Messages API request. It gives the seconds from sending the request to the first `content_block_delta` event, and it serves as the time-to-first-token metric. When extended thinking streams, that first delta is a thinking delta rather than visible text. A streamed request keeps the usual span name, `anthropic.messages.create`, and adds one other attribute, `gen_ai.request.stream=true`. SDK tracing is in beta, so names can change between versions.